**Which user profile ID for our own Claude calls?**

**Q:** Our engineers call Claude for internal tooling. We offer Enterprise Frontier Safeguards (EFS) to customers, so should I make a user profile for ourselves and run those calls through the EFS workspace?

**A:** Don't do either. When a platform that offers EFS makes Claude API requests for its own use, those requests go through the platform's internal organization, and they carry no user profile ID. Leave out the `anthropic-user-profile-id` header for that traffic. The header and the customer routes (the workspace with EFS on, linked workspaces, the workspace for zero data retention traffic and the workspace without EFS) are for requests made for your customers. Your internal tooling uses the internal organization instead.